Checking a container image for vulnerabilities and finding a security misconfiguration in cloud infrastructure are two separate jobs, and the Snyk Security plugin for Claude lists a scanning type for each. Container images fall under the type called Container Security. Misconfigured cloud infrastructure is the concern of the type named IaC, an abbreviation of Infrastructure as Code.